**Q: I use Claude Code on Vertex, and plugins and skills I never added there have appeared. They look like the ones from Claude Desktop. Will uninstalling Desktop remove them?**

No, they stay after Claude Desktop is uninstalled. Claude Code 2.1.359 (January 5, 2027) changed Claude Code on Bedrock, Vertex, Foundry and gateways to also load the plugins and skills that Claude Desktop offers on the same computer. The loading starts once Claude Desktop has 2.1.359 too.

To turn this off, set both of these settings to `false`:

- `syncClaudeAiPlugins`
- `syncClaudeAiSkills`